# Decision guide: who decides what in Satispay's use of Claude

Anthropic's case study of the payment network Satispay shows where the company placed human judgment as its use of Claude grew. Each situation below gives Satispay's arrangement.

**Code is about to land in the repository.** The engineer owns it. Satispay made this an explicit operating rule and also added AI proficiency to its engineering performance framework. CTO Fabio Rapposelli's phrasing was, "The model is an accelerator, not an authority."

**Another team files a ticket.** Under the issue-to-PR automation pilot, Claude drafted the pull request. The review and the merge stayed with engineers.

**A fraud case needs investigating.** The agentic fraud investigation pilot moved this workflow, which is tied directly to financial loss, from human-in-every-step to agent-led. People remained in the loop for the decisions that warrant it.

**A business team sees a use for Claude.** Demand outside engineering came from the teams themselves. Claude Cowork spread organically through several business units, and once Claude skills were visible internally, roughly 20 requests a day arrived from finance, legal, marketing and operations, including the CFO's request for financial analysis skills. Rapposelli said, "When the tool showed up, they didn't need permission to solve them," referring to the "AI-shaped problems" that people across the company knew they had.

**It is unclear whether a person is needed.** Satispay had not settled this. Both agentic workflows were still pilots, and Rapposelli said, "The work ahead is understanding which decisions genuinely need a person, and which ones we've simply been used to making ourselves."